**Do all Claude models serialize tool inputs identically?**

*My regression suite compares tool input JSON against saved strings. With a newer Claude model, cases containing file paths and accented names fail, though the values look right. JSON is JSON, isn't it?*

Equal values don't guarantee equal text. Unicode escaping and forward-slash escaping differ between Claude model versions, which can make string comparisons on tool inputs fail with newer models. This Python snippet shows two spellings of the same data:

```python
import json

a = '{"path": "docs/café"}'
b = '{"path": "docs\\/caf\\u00e9"}'

print(a == b)                          # False
print(json.loads(a) == json.loads(b))  # True
```

Paths contain slashes and accented names contain Unicode characters, so those cases are the ones exposed. Compare parsed values, using `json.loads()` in Python or `JSON.parse()` in JavaScript.